**Q: We set everything to "Always allow," both the org tool policy and every single custom role. Why is Claude Cowork still asking my team to approve tools that write data?**

Claude Cowork has its own organization setting, named Allow "Always allow" for connector tools, which gates write-capable connector tools. It is off by default. Custom role grants on Claude Enterprise plans can't override it, so your configuration is behaving as designed: even with the organization-wide tool policy and every role grant at "Always allow," members approve these tools per task in Cowork. The per-task approvals continue until that Cowork setting is turned on for the organization, and editing the roles further won't remove them.